Evan Magnussen, platform engineering manager at Garner Health, offered advice to other enterprises rolling out Claude Code's auto mode, the setting in which a classifier evaluates each action instead of asking the user to approve every command. He told them to lean in and build the right controls, so that they can empower engineers while ensuring safe deployment. Anthropic published the advice on August 7, 2026, in "Running auto mode in production."